At a departmental retreat, a professor hears two pitches from new trainees. The first has already chosen the cell type, the technique and the end use. The second says only, "I want to do impactful work in cell engineering." The scientific-problem-selection skill in Anthropic's Bio-Research plugin describes both problems in its Parameter Fixation Strategy. According to the skill, most failure modes in research ideation come from fixing too many parameters (the choices that define a project) at the outset, as when system, method and application are all locked together. It quotes the second trainee's sentence as the opposite error, a statement so broad that it causes paralysis. The sweet spot it recommends is to fix one meaningful constraint and let creativity flow within that boundary.